The Realize Plugin is listed in the Claude plugin marketplace on claude.com. According to its listing, it lets a user work with Realize campaigns in natural language: querying campaigns, pulling performance reports, and creating or updating campaigns, ad items and conversion rules. The plugin is powered by the Realize remote MCP, which connects to mcp.realize.com, and its page offers an "Add to Claude" link.